# Code review: a retention setting for Claude Code

**Proposed change to `~/.claude/settings.json`**

```json
{
  "cleanupPeriodDays": 0
}
```

The author's description: "Clear out old Claude Code session data as quickly as possible, auto memory included."

**Comment 1: the value is invalid.** `cleanupPeriodDays` is the age in days beyond which Claude Code deletes session data under `~/.claude`, such as transcripts, plans, debug logs and caches. Setting `0` fails with a validation error. The minimum is 1, and leaving the key out gives the 30-day default. Deletion also depends on Claude Code being able to safely determine the retention period; when it can't, it pauses the cleanup sweep. The shortest valid form is:

```json
{
  "cleanupPeriodDays": 1
}
```

**Comment 2: consider what else a short period removes.** `~/.claude/file-history/<session>/` keeps snapshots of files as they were before Claude edited them, and checkpoint restore uses those snapshots. On v2.1.359 or later the directory also receives copies of some gitignored `.env` files from removed worktrees. These are plaintext files that are deleted at the same cutoff. Automatic removal of orphaned worktrees follows this number too.

**Comment 3: auto memory is not covered.** Auto memory, Claude's notes to itself across sessions, sits in `~/.claude/projects/<project>/memory/`. The sweep doesn't delete those memory files, and Claude Code removes the directory only when it has been empty for the entire retention period. Older releases differed: before v2.1.228, the sweep treated folders inside the memory directory as session data and could delete old files beneath it.

**Verdict:** replace `0` with a valid number and drop the auto memory claim from the description.